**Question:** Finance forwarded me a note about "global endpoint pricing" from September 2025. We call the Claude API directly. Did our prices change?

**Answer:** They did not change because of this. Global endpoint pricing was introduced on September 29, 2025, for two cloud platforms that offer Claude: Amazon Bedrock and Vertex AI. Pricing on the Claude API was unaffected by the change.

What matters is which platform your requests go through. A team that calls Claude only through the Claude API can tell finance that the note does not apply to it. If some other group in your company reaches Claude through Amazon Bedrock or Vertex AI, that usage is where global endpoint pricing is relevant and worth reviewing.